Stripe, if connected, contributes three items to the Revenue & Sales section of the business-pulse skill in Anthropic's Small Business plugin. Revenue is taken from paid invoices in the reporting window through `list_invoices`. Failed payments come from a Stripe API read of charges/payment intents, and any failed charge over 200 in the business's currency is flagged. Disputes come from another API read, and every dispute opened in the window goes to the report's watch list, named.